Programmatic Tool Calling (PTC) is a capability of the Claude API in which Claude writes code that calls tools and processes what they return, all inside the code execution environment. Instead of making a round trip through the model for each tool invocation, the code orchestrates the calls itself. PTC has two main strengths. It dramatically reduces context consumption when the data is large and rich in metadata, and it optimizes workflows with sequential dependencies, where a later tool call needs the result of an earlier one.